# Briefing: finding all the AI a company uses during ai-governance-legal onboarding

**Subject.** The cold-start interview of the ai-governance-legal plugin (Anthropic's claude-for-legal repository) asks about the AI a company knows it uses, then probes for the AI nobody approved as AI.

**Sizing questions.** Whether or not the user sets up a system inventory, the interview lightly asks:

- what kind of AI touches the company: generative, classification, recommendation, automation or something else
- who experiences it
- whether the company trains or fine-tunes models or only consumes third-party AI
- whether it keeps model cards, system cards or similar documentation
- who manages vendor AI relationships
- whether AI feeds decisions that affect employees or customers

**Shadow AI.** After the formal tool inventory, the interview covers three categories. The first is AI embedded in approved tools, such as Slack AI summaries, Microsoft Copilot, Salesforce Einstein, Gmail smart compose and Zoom AI Companion, which many organizations never triaged as AI. The second is consumer AI that employees adopt without central approval, such as ChatGPT, Gemini, Claude or Perplexity. The third is vendor AI the company may not know about, such as CRM scoring, document classification or HR screening.

**Where to look.** The interview suggests asking IT about SaaS spend, browser extension usage and DLP alerts, and putting a direct question to vendors: "Does your product use AI or machine learning for any feature we've enabled?"

**Recording.** Anything found enters the use case registry as `[UNDOCUMENTED — NEEDS TRIAGE]`, and the triage skill picks it up. The skill calls a registry limited to formal deployments, while unapproved tools keep running, "a registry that lies."

**Priority.** A company that both builds and deploys AI gets depth first on whichever side is currently the larger governance surface area.